**Reassigning managed MCP servers or reordering groups in Claude Desktop**

Giving a group's members a different set of managed MCP servers, or changing the priority order of groups, is an update to the Claude Desktop deployment configuration that the Compliance API records. The first shows up as `group_settings["<group id>"].mcp.managedServers` and the second as `group_settings.entries`, with the actual values left out. To find them, fetch `GET /v1/compliance/activities` and look in the `local_execution_settings_changed` array of the `claude_desktop_deployment_configuration_updated` activity.